An office manager at a small company, who has no legal training, has finished reviewing a vendor contract with Claude and asks for it to be sent out for signature.

The vendor-agreement-review skill in Anthropic's claude-for-legal repository places a gate here. Before generating a signature envelope or routing for countersignature, Claude is to read `## Who's using this` in the plugin's configuration:

```
~/.claude/plugins/config/claude-for-legal/commercial-legal/CLAUDE.md
```

If the Role is Non-lawyer, the skill supplies this warning: "This step has legal consequences (signing binds the company to the whole agreement). Have you reviewed this with an attorney?" A yes lets the step proceed. A no leads to a one-page brief to bring to an attorney.

The skill tells Claude not to proceed past this gate without an explicit yes, so the office manager's request alone is not enough to start the envelope.